**Archiving an agent kills its MCP identity tokens instantly, right? We run self-hosted Claude Managed Agents.**

Only the future ones. Archiving the agent is one of two ways to stop its agent identity tokens, the signed JWTs that your server sends with the agent's MCP calls. The other is to remove the MCP server entry from the agent.

Neither action recalls a token that has already gone out. Such a token stays valid until the time in its `exp` claim, which by default is at most 5 minutes away. During that window, whoever holds the token can still act as the agent at the token's audience, so plan for that delay when you shut an agent's access down.